**One request that streams both reasoning and answer?**

*Beginner here, sorry if it's obvious. Could someone show the whole request object for Claude Opus 5.6 in the TypeScript SDK? I want a summary of its thinking plus the reply, ideally without making two calls.*

A single streaming call carries both:

```typescript
import Anthropic from "@anthropic-ai/sdk";

const client = new Anthropic();

const stream = client.messages.stream({
  model: "claude-opus-5-6",
  max_tokens: 64000,
  thinking: { type: "adaptive", display: "summarized" },
  messages: [{ role: "user", content: "Analyze this problem" }],
});
```

`type: "adaptive"` is the only thinking mode Claude Opus 5.6 accepts. `display: "summarized"` is the part people forget, and without it this model returns empty thinking text. Loop over the result with `for await (const event of stream)`. Summaries come as `thinking_delta` deltas and the reply as `text_delta` deltas. On Claude Opus 5.6, each summary shows up only once its thinking block has finished.